**Can I use `--output` or `--load-workers` with mcpdo?**

I run my load tests through mcpdo. I want to save every call, and maybe generate load from several processes. Same flags as the CLI, right?

Not for those two. MCP Inspector load testing shares one engine across the web client, the CLI and mcpdo, but `--output`, which saves every call, and `--load-workers`, which uses multiple generator processes, are available only in the CLI. For either feature, start the run with `mcp-inspector --cli <server> --method tools/call --tool-name <name> --load` and add the flag there. The CLI connects, runs and disconnects, where mcpdo would use an open connection inside its daemon.